"Allow limited network access" is the toggle a Claude user switches on, when prompted, to give Claude access to external data sources. It is needed for Claude to work with uploaded .xlsx, .pptx, .docx, or .pdf files, which happens within a contained environment. Claude can then create slides, perform analyses, and add suggested edits such as contract redlines. In Chat, an uploaded file is not edited in place: Claude creates a new version, which can be downloaded or opened in Drive.